Because an agent authored them, the `/workspace` files that you copy out of self-hosted Claude Managed Agents sessions during a restore or redeploy call for caution. Extract each archive into an empty directory, and keep `git` from running there, whether you type it yourself or an editor or shell prompt invokes it. You also want to know that the copy captured what you wanted, and listing the archive's contents with `tar -tf` lets you verify that the expected files are present.